**Am I right that /kb-article treats an inaccurate help article as more harmful than having none at all?**

That's right. The knowledge base (KB) writing best practices in the /kb-article skill, which belongs to the customer-support plugin in Anthropic's knowledge-work-plugins repository, state it this way: "Maintain aggressively — a wrong article is worse than no article." The principle is the skill's reason for aggressive upkeep. It also supplies a maintenance schedule, which includes weekly status updates on all open known issues, a monthly check that flags articles not updated in 6+ months, and a quarterly accuracy audit in which the support team reviews top-traffic articles.